**What `"default"` does in the Claude API's `fallbacks` parameter**

Setting `fallbacks` to `"default"` tells the Claude API to retry a declined request on another model. The API looks at the request's refusal category and sends the retry to the fallback model that Anthropic recommends for that category. Some categories have no recommended fallback, and for those the refusal stands. Anthropic announced this setting in beta on July 24, 2026, and it needs the `server-side-fallback-2026-07-01` header.